**Unblocking a developer whose usage credits reached a spend limit**

Raising a limit under **Organization settings > Usage** (claude.ai/admin-settings/usage) is the fix when a Claude Code request would be charged to usage credits that have already hit an admin-set spend limit. The message tells the admin which limit to raise. Waiting is an alternative only if a plan reset time appears in the message as well. Developers in this situation see one of three wordings: "You've hit your individual spend limit", "org's monthly spend limit", or "team's shared budget".